**Raw JSON schemas: when to send one**

"Raw JSON schema" means a schema handed to Claude's structured outputs feature as plain JSON instead of being derived from a type in your programming language. Structured outputs make Claude's response follow whichever schema accompanies the request. The raw form suits three origins: a schema stored in a file, one taken from an OpenAPI spec, and one assembled by code at runtime.